A cost analyst multiplies his company's token counts by the published API prices and finds that the actual Claude Enterprise usage charges are higher for certain models. One setting to check is US-only inference. When an Enterprise organization has the US-only inference setting turned on, its usage is billed at 1.1x standard API rates for Claude Opus 4.6, Claude Sonnet 4.6, and later models. The plan type makes no difference here, since the multiplier applies to self-serve and sales-assisted plans equally. If the setting is on for his organization, he should multiply the standard-rate cost of usage on those models by 1.1. Usage on Claude Sonnet 4.6 that would cost $1,000 at standard API rates is billed at $1,100, and the same multiplier holds for Claude Opus 4.6 and later models.